**Adjusting Claude Code without waiting for a turn to end**

A user who wants to change permission rules while Claude is still working has been able to do so since Claude Code 2.1.234, and the edited rules govern the remainder of that turn. The command for this is `/permissions`. Adding a directory mid-work became possible too, through `/add-dir <path>`. Six dialogs open in the middle of a turn when Claude Code runs in its fullscreen terminal user interface (TUI): `/advisor`, `/config`, `/help`, `/theme`, `/autocompact` and `/add-dir`.